**Workspace exists, service account exists. How do I connect them in Terraform?**

Use a third resource. In the Anthropic Terraform provider, `anthropic_workspace_service_account` adds a service account to a workspace and sets its role there. With a workspace named `research` and an account named `ci` declared in the same configuration, the membership looks like this:

```hcl
resource "anthropic_workspace_service_account" "ci" {
  workspace_id       = anthropic_workspace.research.id
  service_account_id = anthropic_service_account.ci.id
  workspace_role     = "workspace_developer"
}
```

The first two arguments reference the IDs of the workspace and the account, and `workspace_role` gives the account the developer role in that workspace. The membership matters because a service account on the Claude API is only an identity, whose abilities come from workspace memberships and from the federation rules that target it.